**MCP prompts: specialization and reusability**

Model Context Protocol (MCP) prompts, the pre-written instruction templates that a server defines, offer specialization and reusability. Specialization means a prompt can be tailored to the server's specific domain and capabilities. Reusability means multiple client applications can use the same well-crafted prompts, so the instructions are not tied to a single application.